# Design note: sizing the text a Claude Code hook returns

**Context.** Our Claude Code `PostToolUse` hook runs a linter after each edit. It must give Claude the findings and give the user a short warning. Lint reports can be long.

**Placing the text.** Hook JSON output has three kinds of fields: universal ones such as `continue`, the top-level `decision` and `reason` pair that some events use to block or give feedback, and the nested `hookSpecificOutput` object, whose `hookEventName` field is required and names the event. We use two kinds:

```json
{
  "systemMessage": "Lint found 12 problems",
  "hookSpecificOutput": {
    "hookEventName": "PostToolUse",
    "additionalContext": "Fix the unused imports in src/app.ts."
  }
}
```

`additionalContext` goes into Claude's context window. `systemMessage` is a warning for the user; consumers of Agent SDK or `--output-format stream-json` output can receive it as an `SDKInformationalMessage`.

**The budget.** Claude Code caps `additionalContext`, `systemMessage`, `initialUserMessage`, and plain stdout at 10,000 characters. The two strings above don't share an allowance, because JSON fields are measured one at a time. Other hooks on the same event don't reduce it either. Plain stdout, by contrast, is measured in its entirety.

**Overflow behavior.** An oversized string is saved to a file in the session directory, and what takes its place is the path with a preview of up to the first 2,000 characters. `PreCompact` stdout is exempt from that handling. Claude Code makes no request for Claude to read the file.

**Decision.** The hook condenses its findings so that `additionalContext` stays within 10,000 characters, since Claude must always see them.